**Mentoring conversation: how much code has to change?**

A junior developer had PHP, Ruby and Rust programs that already called the Claude API. She asked a senior colleague what it would take to run them on Claude Models on Google Cloud (Anthropic managed), the Anthropic-operated Claude API reached through a Google Cloud project.

"The install line and the constructor change," he said. "The clients are in beta. PHP and Ruby each add a Google auth library beside the SDK, and Rust turns on a Cargo feature." He wrote out all three.

```bash
composer require anthropic-ai/sdk google/auth
gem install anthropic googleauth
cargo add anthropic --features google-cloud
```

```php
use Anthropic\GoogleCloud\Client;

$client = new Client();
```

```ruby
client = Anthropic::GoogleCloudClient.new
```

```rust
let client = anthropic::platforms::google_cloud::Client::from_env()?;
```

"What about the code that parses streamed output?" she asked.

"It stays. Streaming, responses and request bodies are the Claude API's, and the `anthropic-version` and `anthropic-beta` headers carry over as well. The URL is what differs, and the client builds it from your configuration, so you don't write the endpoint by hand in SDK code."

She wanted to know whether the methods had new names. He said that after construction the client is used like the regular `Anthropic()` client, and gave `client.messages.create(...)` and `client.beta.sessions.*` as examples. He added one caution: the platform has per-feature availability limits, so she should confirm each feature her programs rely on before assuming that a familiar call is supported there.